**When XML tags are most useful in Claude prompts**

XML tags, the opening and closing markers that delimit parts of a prompt, are most useful with Claude in four situations:

- The prompt includes large amounts of context or data.
- It contains multiple distinct types of content.
- The author wants the boundaries between its parts to be obvious.
- Interpolated content, meaning text inserted from variables, might be confused with the instructions.

Simple prompts might not show dramatic improvement from tagging.